# Troubleshooting: my Claude usage limit is filling faster than I expected

**Symptom.** In the Claude app, usage climbs quickly even though the number of messages seems modest.

**Find out which limit is involved.** On Pro, Max, Ultra, Team or seat-based Enterprise, open Settings > Usage and look at **Plan usage limits** at the top. **Current session** reports the share of the five-hour session limit used and the time left in the session, although verified Ultra accounts won't see that limit. **Weekly limits** reports when the weekly limit resets, for all models and for Fable where the plan includes it.

**Possible cause: the work involves more than short messages.** Usage limits are affected by message length, file attachment size and the current length of the conversation. Model choice and effort level matter too. So do tools such as Research and web search, the creation and use of artifacts, and multi-step tasks like running code, creating files or browsing websites. Compare recent chats against this list.

**Possible cause: a project cache expired.** Claude caches documents uploaded to a project, and cached portions count less against limits than new content when referenced again. The cache does not last through a period of inactivity. On returning to a project after a long break, the first message counts the project's content in full again.

**Possible cause: related requests are going out one at a time.** Group related tasks or questions in one message. A set of math problems, for example, should be sent together, not as one message per problem.